**When exactly does memory sync fire on a self-hosted worker, and in which direction?**

It runs after tool calls, no more than once per sync interval, and it goes both ways. In self-hosted Claude Managed Agents, `EnvironmentWorker` writes remote changes to the local store directory and uploads to Anthropic the files that the agent modified. The interval defaults to 15 s, so a burst of tool calls inside that window doesn't trigger a sync for each call.

One thing blocks syncing: every store directory contains a marker file named `.anthropic-memory-store`. If that file is missing or has been altered, the worker won't sync the directory. Leave the marker untouched, and keep any scripts that run in the sandbox away from it.